A management consultant on a Claude Pro plan has a research brief to finish and a train to catch. Her habit is to leave the laptop lid propped open in her bag so long jobs keep running, then email herself the results.

Claude Cowork makes that unnecessary. Cowork, where Claude executes multi-step tasks, runs sessions remotely in the cloud, so sessions and files live with her Claude account and follow her across desktop, web and mobile. She starts the brief on her laptop and closes the lid, and Claude keeps working in the cloud session. On the train she opens the same session in the Claude mobile app, steers it, and picks up the finished output.

One exception applies: tasks needing local files, browser use or computer use require the Claude Desktop app for macOS or Windows, open and connected.